Faster file saving from Claude to SharePoint and OneDrive is generally available for eligible organizations on Team and Enterprise plans, according to Anthropic's Claude changelog. With this capability, the Claude app can supply a file's contents during a save, so that Claude doesn't have to type them out and the save completes sooner.